`type: "message"` and `role: "assistant"` label the JSON that the Claude Messages API returns. Beside them sit `model`, an `id` such as `msg_...`, and `content`, an array of blocks. Three fields begin with `stop_`: `stop_reason`, `stop_sequence` and `stop_details`. The `usage` object holds `input_tokens` and `output_tokens`. A response from `claude-opus-5-6` has this shape:

```json
{
  "model": "claude-opus-5-6",
  "id": "msg_013mHbppMPd2PrVJzGMZPt2D",
  "type": "message",
  "role": "assistant",
  "content": [{"type": "text", "text": "..."}],
  "stop_reason": "end_turn",
  "stop_sequence": null,
  "stop_details": null,
  "usage": {"input_tokens": 21, "output_tokens": 305}
}
```